An insurance researcher is collecting examples of companies that imagine financial products tied to how well AI agents perform. Christel Buchanan, Founder and CEO of ChatAndBuild, a no-code app development platform that uses the Claude Platform, described such an idea in Anthropic's customer case study. "We're creating cognitive derivatives—financial instruments based on agent performance," she said. "Imagine AI agent futures markets, or insurance products for cognitive assets." The futures markets and insurance products were things she invited readers to imagine, part of the company's vision for the future. In the same remarks, Buchanan said: "Linguistic diversity is becoming a competitive advantage, challenging English dominance in AI." The researcher should attribute both statements to Buchanan.